**When the Platform Zero Data Retention terms are required for Claude Opus 5.6**

Claude Opus 5.6 requires 30-day data retention unless an organization qualifies to use it with zero data retention. For an organization with a legacy zero data retention (Legacy ZDR) arrangement, qualifying can involve two separate things: a confirmation of eligibility and, for some uses, acceptance of the Platform Zero Data Retention terms. Anthropic's rules distinguish three kinds of use, namely internal use, non-promptable offerings and promptable offerings.

The terms are the default for an organization that runs a platform offering Claude to its own customers. Its account team confirms eligibility, and it also accepts the terms. There are two exceptions. Terms signed earlier may already cover the model, and an operator whose account team confirms that it has only non-promptable offerings needs no Platform terms for those offerings.

An organization that reaches Claude through a cloud provider signs nothing further with Anthropic for internal use or non-promptable offerings once its Anthropic account team confirms eligibility. Promptable offerings are different: the organization accepts the terms before it proceeds, unless an agreement it has already signed covers the model.

The same division holds for an organization that fits neither of those descriptions but has an Anthropic account team. After the team's confirmation, internal use and non-promptable offerings can run under Legacy ZDR with no extra signature, while promptable offerings wait for the terms, again excepting existing terms that cover the model.

An organization follows the first of these cases that describes it. None of them applies to requests that use Enterprise Frontier Safeguards or to apps that use App Attest. Eligibility also might not reach requests made under the Cyber Verification Program, which sets its own rules for Legacy ZDR.